Hanna's data-import server speaks the Model Context Protocol (MCP). When an import pauses to ask the user about a column mapping and gets an answer, her code resets the job to its initial queued state so that a worker picks it up again.

In terms of SEP-1686 (Tasks, created 2025-10-20), she is moving a task back to `submitted`, which is not a valid path. A task is a state machine wrapping a request, and its receiver must use only the permitted transitions:

- From `working`: `input_required`, `completed`, `failed`, `cancelled` or `unknown`.
- From `input_required`: `working`, `completed`, `failed`, `cancelled` or `unknown`.

The last four in each list are terminal. Neither list contains `submitted`, so Hanna should resume the answered import as `working`.

SEP-1686 is the historical account of the experimental feature in the `2025-11-25` specification. The draft specification places tasks in the `io.modelcontextprotocol/tasks` extension (SEP-2663).